**Q: A coworker told me that installing Claude Code through npm is deprecated. I installed it that way ages ago. Is she right?**

She is. Claude Code 2.1.15 added a deprecation notification for npm installations. It directed users to run the command below or to see https://code.claude.com/docs/en/setup for more options:

```bash
claude install
```

The README in the `anthropics/claude-code` repository also marks `npm install -g @anthropic-ai/claude-code` as deprecated and recommends other installation methods. Version 2.1.15 had one other listed change, unrelated to installation: it improved UI rendering performance with React Compiler.